**Roughly how long does the tutorial's async loop hang on when requests start failing?**

Usually under a minute, or longer if the API says how long to wait. The Python program in Anthropic's "Build an async tool loop" tutorial, which calls the Claude Messages API directly, creates its client with 10 retries in place of the SDK's default of 2:

```python
client = anthropic.Anthropic(max_retries=10)
```

Two situations end the loop. One is that the last of those retries fails too. The other is an error that the SDK doesn't retry at all. In both, the program's final part takes over and stops whatever background tool work is still running.